When a developer needs an agent to carry its conversation history across multiple interactions in Claude Managed Agents, which is in beta, the resource that does this is the session. It brings together two things that were set up independently: one agent and one environment. The pairing produces an agent instance inside that environment, and this instance is what the word "session" refers to.